**A memory file with more than 999,999 lines**

Once a stored file grows past 999,999 lines, a request from Claude to display it should be answered with an error. For `/memories/log.txt`, the recommended string reads `"File /memories/log.txt exceeds maximum line limit of 999,999 lines."` Your application produces that message, because memory operations run client-side. The limit is part of the recommended behavior for `view`, the read command in the Claude API memory tool (`memory_20250818`).